Three arguments go into `anthropic.File()`, a helper in the Claude API Go SDK: a reader, a filename and a content type, in that order. Its result is assigned to the `File` field of `anthropic.FileUploadParams`, where it supplies the filename and content type for the multipart encoding of a Files API upload.

```go
anthropic.File(f, "upload_me.txt", "text/plain")
anthropic.File(report, "report.pdf", "application/pdf")
```

The first line labels a text file and the second labels a PDF. Uploads through `client.Files` use no beta header on SDK 1.65.0 or later.